**I get that the bucket is ours, but surely the encryption key for it comes from Anthropic?**

It doesn't. In customer-owned storage for Enterprise Frontier Safeguards (EFS, in beta), you create the encryption key as well as the bucket, and both live in your own cloud account. That key is what encrypts the bucket.

The choice of provider doesn't change this: an Amazon S3 setup and a Google Cloud Storage setup both start with a bucket and a key that you make. You also create what lets Anthropic in, namely roles on Amazon S3, or custom roles and grants to Anthropic's accounts on Google Cloud Storage. Your cloud provider bills you for key operations along with storage, reads, writes, and any applicable network transfer.